A design agency's staff tried Claude Desktop under an Enterprise Admin Console organization before the systems administrator, Tomás, rolled out a managed profile. He is about to push an app update and wants the machines to stay on his profile.

One group of devices needs attention first: those that used the console before the profile arrived and whose users haven't signed out of the app since. Such a device moves back to the console at its first launch on Claude Desktop 2.37337.0 or later. It needs no new sign-in, doesn't ask the user, and moves even if the stored sign-in has expired. The profile's SSH keys, such as `sshHostAllowlist`, then stop applying.

Tomás prevents this by adding `disableDeploymentModeChooser` to the profile before devices update. `forceLoginOrgUUID` is a partial guard here, because it prevents the move only for organizations that the key leaves out.